"Claude for Security Leaders: Cyber 101 Virtual Workshop with Tenex," held by Anthropic and its partner Tenex, sends attendees away with materials from the session. They receive the triage skill and the prompts used during the workshop, which are ready to use with their own team. They also leave with a clear first step.